Meetings of the Medicare Evidence Development & Coverage Advisory Committee, known by the acronym MEDCAC, have their own search in the CMS Coverage MCP connector. The Healthcare MCP Tool Reference that Anthropic includes with its Prior Authorization Review Skill, a Claude Code skill for health insurance payers, lists that search under the name `cms_search_medcac`.